The Claude Compliance API's beta endpoint `GET /v1/compliance/organizations/{org_uuid}/user_preferences` returns two pieces of text per member: the "Instructions for Claude" text and the "Global instructions" text for Cowork, Claude's desktop agent. Both are account-level settings rather than per-organization settings. A member who belongs to several Enterprise organizations therefore shows the same text under each of them.